Trusting an outside identity token for Claude API access means answering three questions: who signed it, what its claims must look like, and which identity it may act as. The signer is registered as a federation issuer (ID prefix `fdis_`), the identity is a service account (`svac_`), and a federation rule (`fdrl_`) connects the two through conditions on the claims. You configure all three in the Claude Console as the prerequisite for Workload Identity Federation.